# Questions and Answers: Claude Code Login and Connection Problems

**The short login URL shows an error. How do I get the full one?**
Set `CLAUDE_CODE_FULL_SIGN_IN_LINK` to `1` in your shell or in user settings. Claude Code v2.1.330 or later then prints the complete login URL, which is also what a script needs if it reads values from the URL.

**My Google Cloud credential file names my company's token service instead of a Google host. How do I allow it?**
List it in `CLAUDE_CODE_GOOGLE_CREDENTIAL_HOSTS`, available in v2.1.341 or later. Entries are comma-separated, and each is written as `host` or `host:port`. Add a host only if it is your company's token service. The variable goes in the environment that starts Claude Code or in endpoint-managed settings.

```bash
export CLAUDE_CODE_GOOGLE_CREDENTIAL_HOSTS="tokens.example.com:8443"
claude
```

**A TLS-inspecting proxy on my network mishandles compressed requests. What can I change?**
Set `CLAUDE_CODE_GZIP_REQUEST_BODIES` to `0`. By default Claude Code gzips large Claude API, telemetry and artifact publish bodies sent to `api.anthropic.com` over direct connections. It already skips compression if you send requests through a proxy, configure a client certificate or set `NODE_EXTRA_CA_CERTS`, so the variable is useful for a proxy that Claude Code can't detect.

**My IDE is open, yet Claude Code doesn't auto-connect to it. Is there a workaround?**
Set `CLAUDE_CODE_IDE_SKIP_VALID_CHECK` to `1`, which makes Claude Code skip the validation of IDE lockfile entries during connection.